Developers who want an identifier for a request sent through their Google Cloud project to the Anthropic-run Claude API can look in the response headers. On this offering, Claude Models on Google Cloud (Anthropic managed), a response that succeeds includes the ID in a header. That header is spelled in lowercase with a hyphen: `request-id`.